Moments after seeing a success message for a new browser tool in Claude Code, a site reliability engineer checks its status and finds a red flag saying it failed. He assumes the setup is broken and is ready to start over.

He should wait first. The `Added` confirmation from `claude mcp add` means only that the entry for the local MCP server (a Model Context Protocol tool program on his machine) was saved, not that its command runs. The real check is:

```bash
claude mcp list
```

For a server started through `npx`, such as Playwright, this first check can show `✘ Failed to connect` while the package is still downloading. He waits a moment and runs it again, and once the download finishes the status changes to `✔ Connected`. If it still fails after a couple of retries, it is time to troubleshoot.